Prompt caching has a minimum cacheable prompt length, which is the smallest prompt that can be cached, and the figure depends on the model. For Claude Opus 4.8 (`claude-opus-4-8`) the minimum is 1,024 tokens. This threshold is lower than the one on Claude Opus 4.7, so Claude Opus 4.8 can cache shorter prompts than its predecessor.